To stop every user of the Claude for Office add-in from authoring skills, whatever document is open, an admin can write one short rule:

```json
{ "effect": "deny", "action": "skills.authoring" }
```

The rule names no document, and that omission makes it apply everywhere. The result is the same as listing the feature in `disabled_features`, the add-in's flat on-or-off list. Such a rule is an `access_policies` statement with no `resource`, the exact equivalent of `disabled_features`.